A Console Admin API key is a stored secret for managing a Claude Console organization. It belongs to the organization and not to any person. The key fits two situations: an automated job that has no identity provider, and a tool that takes only a key as its credential.